Marta administers Claude Desktop on 3P for a logistics software team. Engineers keep clicking through a prompt once and never seeing it again for the ticketing tool, and she wants their consent to last only one working session.

The configuration key `mcpPersistentAlwaysAllowEnabled` covers this, and it applies to Code sessions, where Claude Desktop runs Claude Code. With the key set to `false`, the approval prompt for an MCP tool shows **Allow for this session** where **Always allow** used to be, and nothing is written to Claude Code's settings files.

Older permissions survive. Allow rules already in those files, and hooks, keep allowing the tool until someone removes them. The one exception is the built-in Microsoft 365 connector's write tools: Claude Desktop then ignores allow rules that users saved for them, although a hook can still allow them.